**Rapid7 Bulk Export: how the plugin moves vulnerability data**

Rapid7 Bulk Export is a plugin in the Claude marketplace. Its listing sums up its purpose in one line: "Export and analyze Rapid7 InsightVM vulnerability data via SQL queries". That line names two activities, getting data out of Rapid7 InsightVM and then examining it, and SQL queries are the means of examination.

The plugin's work falls into three stages. In the first, it connects to the Rapid7 Bulk Export API, which shares its name with the plugin, and fetches two kinds of data: vulnerability data and asset data. In the second, it loads what it fetched into a DuckDB database, and that database is local. In the third, it exposes SQL query tools, which the listing describes as being for "AI-powered security analysis".

The API and the database therefore hold different roles. The Rapid7 Bulk Export API is where the vulnerability and asset data comes from, while the local DuckDB database is where the plugin puts it.

Beyond this sequence, the marketplace listing claims support for three further capabilities:

- export reuse
- EPSS-based prioritization
- cross-cloud vulnerability tracking

The listing names these capabilities in a single sentence and does not describe how each one works.